# A profile works in the terminal but not in the SSH session

An AWS profile can succeed in a terminal on a Linux or macOS SSH host and still fail to sign in for the Claude Code engine. In Claude Desktop SSH remote sessions on Amazon Bedrock (7.37095.0 or later), this happens when two conditions meet: the profile assumes a role, and a proxy is the host's only route to AWS. The related setup step is checking network access, which means making sure the AWS hosts used for the profile's sign-in are reachable from the SSH host.